A theater company's new systems administrator wants a to-do list of Claude settings that still differ from what is recommended. The developer keeps only the controls rated as failing, and directory sync, which is switched off, never makes the list.

In the Security posture results of Claude Platform's Compliance API (`GET /v1/compliance/organizations/{organization_id}/security_posture`), `rating` is a control's result, and it follows from `status`, which gives the reason. A `passed` rating does not always mean the recommended value is met, as this abridged entry shows:

```json
{
  "id": "directory_sync_enabled",
  "status": "failed_check_accepted_risk",
  "rating": "passed",
  "current_value": "Off",
  "desired_state": "On"
}
```

The status `failed_check_accepted_risk` means that the automatic check fails and an accepted risk is in effect. The to-do list therefore needs to read `status` too, and can show such controls in a separate "risk accepted" group.